**`model` and `stop_details.recommended_model` side by side**

`model` and `stop_details.recommended_model` each help explain a Claude API refusal that survived fallback, the retrying of a declined request on another model. When every model declined, the response is the final model's refusal and `model` identifies that model. `stop_details.recommended_model` speaks to a different cause: it names a model when the fallback model was rate limited or overloaded. Those two conditions are not the full list of cases in which no fallback runs, so other reasons for a missing fallback attempt remain possible.